The Brand Guidelines Output Template (guideline-template.md) is a reference file in the guideline-generation skill of the Brand Voice plugin, which Tribe AI built for Claude Cowork. The plugin is kept in Anthropic's knowledge-work-plugins repository on GitHub. The template is raw markdown that lays out the complete structure of generated brand voice guidelines. Each part is filled in from the brand materials that were discovered and analyzed, and any part with no data behind it is omitted instead of being kept as an empty placeholder.